**Where does `cache_control` go for the computer toolset? I pass an object to `tools`, so there's no JSON for me to edit.**

Set it through the `toolConfigs` option. With the Anthropic TypeScript SDK's beta computer toolset (`computer_toolset_20260801`), you hand `tools` an instance of your `BetaAbstractComputerToolset20260801` subclass, and the whole family of desktop tools goes out as one `tools[]` entry. `toolConfigs` sets `cache_control` on that entry:

```ts
const desktop = new MyDesktop(backend, {
  confirm,
  toolConfigs: { cache_control: { type: 'ephemeral' } },
});
```

`MyDesktop` is your subclass, `backend` is its connection to the desktop, and `confirm` is your approval callback. Don't mix this option up with `configs`, which has a different job: turning an individual tool off, as in `configs: { zoom: { enabled: false } }`.